# First responses and tickets: how Claude Tag divides help channel work

Requests in an internal help channel usually need one of two things before anything else can happen. Some need an answer that already exists in the team's policies. Others lack a detail, and someone has to ask the requester for it. Claude Tag, which places Claude in a channel as @Claude, can supply this first response to every request in an IT help channel, working from the IT knowledge base connected to that channel.

The conversation then continues in the request's thread. Anyone in the thread can answer Claude without tagging it again, so a requester who has been asked for a missing detail simply replies.

Not every request ends with a policy answer. Some need a decision from the owner, the person responsible for the channel's requests. For these, Claude files one complete ticket that contains the context and assigns it to the owner. The authority does not move: Claude prepares the ticket, and the owner makes the decision.

Turning a thread into a ticket has a precondition. The ticketing tool must be connected to that channel with write access. When it is, Claude files the request under its own name and sets the owner as the assignee.

| Request needs | What Claude Tag does |
|---|---|
| An answer from policy | Replies from the knowledge base |
| A missing detail | Asks the requester in the thread |
| The owner's decision | Files one complete ticket, assigned to the owner |